**`max_content_tokens` and `user_location` in Claude Managed Agents**

`max_content_tokens` and `user_location` are tool-specific options added to Claude Managed Agents on August 19, 2026. Each belonged to one tool's entry in the `configs` array of `agent_toolset_20260401`: `web_fetch` accepted `max_content_tokens`, and `web_search` accepted `user_location`. In the typed SDKs, the same update turned `configs` entries into per-tool types.